**I'm drafting our runbook. Who at Anthropic should I list for "are we on ZDR?" and "please remove data a non-ZDR feature stored"?**

List your Anthropic account representative for both. To confirm whether your organization has Legacy zero data retention (Legacy ZDR) for the Claude API, you can ask the representative or check your contract terms.

For data held by features that aren't ZDR eligible, such as the Batch API, the Files API or code execution, the representative is the person to discuss deletion options with. Some of these features also tie retention to your own deletion: Files API files are retained until explicitly deleted or until their configured expiration, and user profile data is retained until you delete the profile.